A warehouse picking app keeps an outbox of everything it sends to its agent and clears an item once the item shows up on the live feed. Two kinds of entries occasionally stay stuck, and the app keeps resending them.

The outbox idea mostly works, because the Claude Managed Agents event stream echoes back six user-sent types: `user.message`, `user.interrupt`, `user.tool_confirmation`, `user.tool_result`, `user.custom_tool_result` and `user.define_outcome`.

Two exceptions explain the stuck entries. A `user.tool_confirmation`, which approves or denies a tool call that paused for approval, gets no echo if the call closed first. A `user.interrupt` sent while the session is paused at its budget is accepted and ignored, and never appears. For these two cases, the outbox needs a way to clear an entry that doesn't depend on an echo. The renderer should also expect its own messages on the stream, so that it doesn't display them a second time.